**Skill and plugin keys in Claude Desktop on 3P**

The managed configuration of Claude Desktop on 3P (third-party) has five Capabilities keys for skills and plugins:

- `disableBundledSkills`: Disable bundled skills and workflows
- `skillCreationEnabled`: Allow user-created skills
- `skillScanningEnabled`: Skill and plugin security scanning
- `userPluginMarketplacesEnabled`: Allow user-added plugin marketplaces
- `userPluginUploadsEnabled`: Allow user-added plugins

All of them are badged for the Admin Console, so they also work with that kind of deployment.